Some teams prefer not to guess what a slightly misnamed tool or parameter was meant to be. They can let Claude Sonnet 5.5 fix the call itself, which it usually does on the following turn once it learns the right name. The application sends back the exact expected name, for example `Bash` in reply to a call made to `bash`, inside a `tool_result` marked with `is_error: true`.